**Q: My MCP server's URL has a token in it. I quoted the whole thing so the shell wouldn't break it, but Claude Code still refused. Isn't quoting enough?**

Quoting solves a different problem. Quotes make your shell pass an address containing `?` or `&` in one piece, but they don't change what the address holds. When the URL appears to contain a secret, `claude mcp add --web` stops with `That address looks like it has a secret`.

There are two ways forward. Take the secret out of the address and run the command again, or go to claude.ai/customize/connectors and proceed as the message says. The `--web` form, which adds the server to your claude.ai account as a connector, takes only a name and an https address.